**Can I keep using my Mac while Claude Code is clicking through an app, or do I have to sit on my hands?**

That depends on two versions. Computer use is the Claude Code CLI feature that lets Claude open apps, click, type, and see your screen on macOS. If you run macOS 15 or later and Claude Code v2.1.340 or later, Claude can work in the background and your Mac stays available to you.

Both conditions must hold. On macOS 14, or with a Claude Code release older than v2.1.340, Claude takes full control of your screen while it works. You can check your Claude Code version with:

```text
claude --version
```

Even in the background, Claude may ask for full control if a step needs the whole screen.